**Giving analysts web search when the model provider has none**

Priya manages desktops at an insurance firm that runs Claude Desktop on 3P (third-party) against an inference provider with no built-in search. Her analysts keep pasting search results from a browser into their chats.

The bundled web search connector removes that step, because it runs web search from the user's device. Priya turns it on by adding an entry to the `managedMcpServers` managed-configuration key with `server` set to `websearch`. The `server` field names a bundled connector and is set instead of a transport. The in-app configuration window calls this connector **Web search**.

```json
{
  "name": "web-search",
  "server": "websearch",
  "provider": "brave",
  "headersHelper": "/opt/acme/search-auth.sh"
}
```

The `headersHelper` script supplies the search API key. Organizations whose inference runs on the Anthropic API or Vertex do not need this entry, since the model's built-in web search is available there.